**Hi, first week with .NET here. I have an `AnthropicClient` created, but what do I actually hand it to ask Claude Opus 5.6 a question?**

You hand it a `MessageCreateParams` object, which describes the request. With the Anthropic C# SDK, a basic one fills three properties: `Model` names the Claude model, `MaxTokens` caps the length of the reply, and `Messages` holds the conversation, here a single `UserMessageParam`. These types come from the `Anthropic.Models.Messages` namespace.

```csharp
using Anthropic;
using Anthropic.Models.Messages;

AnthropicClient client = new();

var parameters = new MessageCreateParams
{
    Model = "claude-opus-5-6",
    MaxTokens = 16000,
    Messages = [new UserMessageParam { Content = "What is the capital of France?" }]
};
var response = await client.Messages.Create(parameters);
```

The last line sends the request through `client.Messages.Create`, which you `await` to get the response.